**The reference Docker Compose file for MCP tunnels: first release**

The reference Docker Compose file belongs to the Claude Enterprise MCP tunnel stack, which can be deployed on a Linux host with Docker Compose as an alternative to Helm on Kubernetes. Its first published release was 3.0.0, which came out on December 15, 2026. That release number is the version of the Helm chart, under which each tunnel stack release is listed.